**Q: I read the MCP Financial Services Interest Group charter back in the summer of 2026. Has anything changed since, and is the newer wording final?**

The initial charter of the Financial Services Interest Group (FSIG) in the Model Context Protocol (MCP) community was dated 2026-06-25. A second changelog entry followed on 2026-11-20, when a clarification was proposed in three areas: problem-first scope, existing-solution discovery, and escalation led by Working Groups (WGs). That entry was recorded as a proposal subject to Core Maintainer approval, so it shouldn't be treated as final on the strength of the date alone. The approach described in the charter is to identify first how existing MCP primitives and publicly shareable industry patterns address a problem, then bring any unresolved protocol gap to the appropriate WG.